Only 25 subagent threads fit in one multiagent session of Claude Managed Agents (beta), a session where a coordinator agent delegates to other agents. Threads are persistent, so a subagent that has already reported can still receive a follow-up, and its idle thread continues to count. A session that runs through many rounds of delegation can fill up with such threads. The way to continue past this child thread limit is to archive the threads that are finished.